A wedding caterer sees a name at the top of her call list, rings the number, and finds that the person has no memory of her business. She wonders how a stranger came to be ranked first.

Anthropic's Small Business plugin addresses this in its lead-triage skill, which warns that the `hs_email_open` field is cumulative. The field counts email opens, and because the count adds up over time, opens from a year-old campaign can make a cold lead look hot and push up its engagement score. The skill illustrates the failure like this:

```
Lead has 20 opens (all 11 months ago). Scores 25/25 on engagement.
Appears as #1. Owner calls; lead has no memory of the brand.
```

Twenty opens earned a full engagement score in that example even though every one was 11 months old.